Updating a Zoom Events ticket falls under the same write scope as creating tickets: `zoom_events:write:ticket`. An app that removes a ticket needs to look at `zoom_events:delete:ticket` instead, while reads are split between `zoom_events:read:ticket` for one ticket and `zoom_events:read:list_tickets` for the listing. All four come with an `:admin` counterpart, such as `zoom_events:delete:ticket:admin`. These mappings of API endpoint to OAuth scope are from the Tickets table in `granular-scopes.md`, a reference file of the Zoom plugin in Anthropic's knowledge-work-plugins repository.